A member of a running-club app writes in: "I left my Claude account open on a hotel computer, so I logged out everywhere. Now your app has kicked me out too, and I never disconnected it." The developer, whose app signs people in with their Claude accounts, finds that the member's token refresh failed with `invalid_grant`.

The two events fit together. With Sign in with Claude, in beta on Claude Platform, a user clicking **Log out of all devices** on claude.ai can cause an app's refresh to return `invalid_grant`. A refresh is the request in which the app uses its stored refresh token to get new tokens without another sign-in.

The running-club app handles this like any `invalid_grant` on refresh: it treats the member as signed out and sends them to sign in again with offline access, the permission that lets the app keep its access.